**Q: I'm building a spending dashboard in C# and would love to filter by newer products like Claude Meetings and Claude Science. Which Anthropic C# SDK version do I need, and did analytics get anything new around then?**

Use 13.23.0 or later to have both products. The product filter of the usage and cost reports gained Claude Meetings in 13.21.0 (2026-12-14) and Claude Science in 13.23.0 (2026-12-18). Version 13.21.0 also added chat and session tags to those reports.

Analytics grew over the same week. Version 13.22.0 (2026-12-16) added plugin IDs to organization plugin analytics. Version 13.23.0 added connector file upload and download counts to user analytics, and each user's tagged request count to the analytics users report.